`scripts/package_skill.py` is the packaging script used by the skill-creator skill in Anthropic's anthropics/financial-services GitHub repository. It takes the path to a skill folder, the directory containing a Claude skill's SKILL.md and bundled resources, and builds a distributable .skill file from it:

```bash
scripts/package_skill.py <path/to/skill-folder>
```

A second argument is optional and specifies the output directory. In this form the directory is `./dist`:

```bash
scripts/package_skill.py <path/to/skill-folder> ./dist
```